**New to this! I'm working through the Claude Academy course on Amazon Bedrock, and there's a `run_tools()` function. What is it for, and does it only handle one tool call?**

`run_tools()` is a Python helper in the Claude Academy Amazon Bedrock course, and it isn't limited to one call. It processes all the tool use requests in Claude's response and creates a properly formatted tool result part for each request. A tool result part holds the tool use ID matching the request, the tool's output, and a success or error status.

You pass it the parts of Claude's response, and what it returns goes into a user message:

```python
add_user_message(messages, run_tools(parts))
```

Here `add_user_message()` is another course helper, which adds those results to the `messages` history.